If a request to `/v1/compliance/apps/sessions/local` or `/v1/compliance/apps/sessions/remote` comes back as 403 Forbidden, check how the key begins. A key of the form `sk-ant-admin01-...` is an Admin API key, and that type is refused by both paths. These paths are the Compliance API's two session endpoint families for Claude Enterprise organizations. They take a Compliance Access Key instead, and even with the right key they offer read access only.